`description`, in an Agent Skill's `SKILL.md` frontmatter, is the field on which discovery of the Skill depends. A good one is specific, includes key terms, and joins two things: the Skill's function and the triggers or contexts in which to use it. A Git Commit Helper Skill shows both halves:

```yaml
description: Generate descriptive commit messages by analyzing git diffs. Use when the user asks for help writing commit messages or reviewing staged changes.
```

The first sentence states the capability, and the second names the requests that should bring the Skill into play.